**We'd like a workspace's stored data encrypted with a key that we manage. Which setting in the Anthropic Terraform provider handles that, and does anything need to be in place first?**

Use the optional `external_key_id` argument on the `anthropic_workspace` resource. It takes the ID of a customer-managed encryption key (CMEK) configuration, and once it is set, data stored for that Workspace is encrypted with the referenced key.

Two things come first. CMEK must be enabled for your organization, since setting the field requires it. You also need a key configuration to point at, and those are created with the External Keys API. Choose carefully, because the field is write-once: a key attached to a Workspace cannot be detached or replaced.